`GetWorkspace` and `GetKey` differ from four similarly named IAM actions on Claude Platform on AWS in how CloudTrail classifies them. They authorize `GET /v1/organizations/workspaces/{id}` and `GET /v1/organizations/external_keys/{id}`, and both are Management (control-plane) events. `GetModel` (`/v1/models/{id}`), `GetUserProfile` (`/v1/user_profiles/{id}`), `GetAgent` (`/v1/agents/{id}`) and `GetSession` (`/v1/sessions/{id}`) are Data (data-plane) events. All six `aws-external-anthropic` actions follow one naming pattern: `Get` plus a singular noun for a `GET` on one resource's ID route.